# Team memo: one MCP setup for our Python, Java and Go services

Three of our services create agents in Claude Managed Agents (beta), and all three need the same tools: the agent toolset plus the tools of our GitHub MCP server. A single agent can list both, and each entry may set its own permission policy, the rule for when a call runs. The Python SDK service is our template:

```python
mcp_servers = [
    {"type": "url", "name": "github", "url": "https://mcp.example.com/github"},
]
tools = [
    {"type": "agent_toolset_20260401"},
    {
        "type": "mcp_toolset",
        "mcp_server_name": "github",
        "default_config": {"permission_policy": {"type": "always_allow"}},
    },
]
```

Both lists go to `client.beta.agents.create()` with a `name` and a `model` such as `claude-opus-5-6`. We chose `always_allow`, which runs calls without a check, because we trust this server. Don't copy that policy to a server we don't trust.

**Java owners.** The Java SDK spells these fields in camelCase: `mcpServers` for the server list, `mcpServerName` on the toolset entry, and `defaultConfig.permissionPolicy` for the policy. The PHP SDK uses the same three names.

**Go owners.** The Go SDK capitalizes the whole acronym: `MCPServers` and `MCPServerName`. The remaining fields are `Tools`, `Name` and `DefaultConfig.PermissionPolicy`.

**Anyone borrowing from C# samples.** The C# SDK shares `Tools`, `Name` and `DefaultConfig.PermissionPolicy` with Go, but writes the MCP fields as `McpServers` and `McpServerName`.

In every language, the server name on the MCP toolset entry must match the name of a server in the server list. Keep `github` identical in both places.